# Worked example: operating a mod's controls from the keyboard in Claude Code

Mods in Claude Code draw buttons, input fields and selects in a shared strip known as the band above the prompt. Suppose a mod has placed an input field, a select and a button there, and a mod's pane is also open. This walkthrough uses default keys only.

1. **Enter the band.** From the chat input, press Ctrl+X Tab. This is `abovePrompt:focus`, and it moves keyboard focus into the band.
2. **Submit the field.** Type a value in the input field and press Enter. `abovePrompt:press` submits a focused input field.
3. **Choose an option.** Tab (`abovePrompt:next`) focuses the select. Down and Up (`abovePrompt:highlightNext`, `abovePrompt:highlightPrevious`) change the highlighted option, and Enter picks it.
4. **Press the button.** Tab to the button and press Enter. A focused button puts you in the `AbovePrompt` context, where Space presses as well, Right also focuses the next control and Left also focuses the previous one. Shift+Tab (`abovePrompt:previous`) steps backward.
5. **Leave.** Escape (`abovePrompt:leave`) returns focus to the prompt. Repeating `abovePrompt:focus` instead continues to each open pane and goes from the last pane back to the prompt.
6. **Collapse the band.** Ctrl+X Ctrl+A (`abovePrompt:toggle`) shrinks it to a one-row hint, and the same keys expand it again.

To rebind any of these, match the keybinding context, meaning the area where a block of bindings applies. `abovePrompt:toggle` and `abovePrompt:focus` apply in `Chat`. Every other above-prompt action applies in the context of whatever holds focus: `AbovePrompt` for the band or one of its buttons, `AbovePromptInput` for an input field, `AbovePromptSelect` for a select, and `Pane` for a mod's pane.